**Status register: what a Claude Enterprise organization can call, and what is in beta**

A Claude Enterprise (claude.ai) organization reaches the Admin API, the programmatic interface for organization management, with an Enterprise Admin API key created in claude.ai. This register sorts its endpoints by who else can use them and by beta status.

| Endpoint or API | Enterprise-only? | Marked beta? |
| --- | --- | --- |
| Members, invites, organization info | No | No |
| Groups | Yes | No |
| Custom-role reads | Yes | No |
| Claude Academy enrollments | Yes | No |
| Spend Limits API | Yes | No |
| Plugins API | Yes | No |
| Claude Tag API | Yes | Yes |
| Project tag endpoints | Yes | Yes |
| Claude Code Managed Settings API | Yes | Yes |
| IP allowlist endpoints | No | Yes |
| Usage and Cost Analytics API | No | Yes |

Notes on reading the register:

- The first row is all that Enterprise gets from the core Admin API resource set. The workspace, workspace member, API key, service account and federation endpoints in that set don't apply to it.
- The IP allowlist endpoints are shared: Claude Console organizations can call them as well.
- The Usage and Cost Analytics API tracks usage and costs. An Enterprise caller needs a key with the `read:analytics` scope. Don't confuse it with the similarly named Usage and Cost API, which is the legacy API for the same data.
- Custom roles appear as reads, so plan around reading them.

A team that tracks its beta dependencies has five rows to record: the Claude Tag API, project tags, Claude Code Managed Settings, IP allowlists, and Usage and Cost Analytics.